**In Anthropic's Autonomous Coding Agent Demo, I assume there's a command-line flag for changing which bash commands the agent may run. Right?**

No, that change is made in code. The Autonomous Coding Agent Demo in the anthropics/claude-quickstarts repository keeps its bash allowlist, the set of commands the agent is permitted to run, in `security.py`. To change it, edit `security.py` and add or remove commands from `ALLOWED_COMMANDS`.

The command-line options that the demo's README lists are `--project-dir`, `--max-iterations` and `--model`, and none of them concerns the allowlist. As the README describes it, the allowlist permits `ls`, `cat`, `head`, `tail`, `wc` and `grep` for file inspection, `npm` and `node` for Node.js, `git` for version control, and `ps`, `lsof`, `sleep` and `pkill` (dev processes only) for process management.